Integrating single-cell RNA-seq data from several batches or experiments is the situation that calls for stripping out technical batch effects without losing the biology. For this purpose, known as batch correction, the suggested tools are Harmony, scVI and ComBat. The recommendation is found in `scverse_qc_guidelines.md`, a reference file of the single-cell-rna-qc skill in the bio-research plugin of Anthropic's knowledge-work-plugins repository, whose quality control workflow does not carry out the correction itself.